**I'm reviewing V2 session code for the TypeScript Agent SDK (0.2.x) and it never calls close(). Is that a bug?**

Not if the session is declared with `await using`. The V2 session API allowed two ways of closing a session. The automatic one relies on `await using`, a declaration available in TypeScript 5.2+, which closes the session once the surrounding block exits:

```typescript
await using session = unstable_v2_createSession({
  model: "claude-opus-4-7"
});
```

The manual one is an explicit call:

```typescript
session.close();
```

Look at the declaration in the code you're reviewing to see which approach it takes. Both belong to the V2 API, which exists in Agent SDK 0.2.x or earlier, was removed in 0.3.142, and is no longer supported.